The admin or owner role, in the Anthropic organization that creates a platform's user profiles, is the one that starts linking an AWS account or Google Cloud project. That person opens **Linked accounts** at `portal.anthropic.com`, the Verification Portal. On Claude Platform on AWS, they sign in from AWS with the **Admin** role and click **Open Verification Portal** on the Claude Console's Grants or Programs page (platform.claude.com/settings/grants). Someone able to manage IAM in the account or project then follows the portal's instructions. An AWS account that should have Enterprise Frontier Safeguards or zero data retention starts its link from AWS instead.